A procurement lead at a biotech company knows how many researchers used Claude Science last month, but she has no denominator. She wants to compare that number with how many people were given access.

Get Activity Summaries (`GET /v1/organizations/analytics/summaries`), open to Claude Enterprise organizations with a `read:analytics` API key, supplies it in `science_entitled_user_count`. The field counts users who held a Claude Science seat entitlement, granted through per-seat RBAC (role-based access control), when the daily snapshot was taken. It is the top of the Claude Science funnel, so she can set it beside `science_monthly_active_user_count`, the users active in the 30-day rolling window.

The entitlement count is independent of the org-level Claude Science toggle, so it does not reveal whether that toggle is on. She should query without a group filter, which would make the field null, and the per-product breakdown must be enabled for the field to appear.